**Some of our failed bucket checks have `role` filled in and others have `null`. Is the Claude API dropping data, or does that mean something?**

It's intentional. In the beta Get Google-Managed Project Data Controls response for Claude on Google Cloud's Agent Platform, `role` is set only when the failed storage check is about one of the accounts that Anthropic uses to reach your Cloud Storage bucket. It then gives that account's kind of access: `ingest`, `maintenance`, `media_erasure`, `read` or `verify`. On any other check, `role` is `null`.

Use it to work out which account a failure concerns, alongside `check` and `message` in the same `failed_checks` entry. Anthropic may add values, so your code should accept a `role` that it doesn't recognize.